A client that gets its final answer only from the agent's reply can wait in vain once a Claude Managed Agents (beta) session has been interrupted with `user.interrupt`. The dynamic workflow run may finish, but the agent might never take the turn in which it responds to the ending notice. Prompting the agent with a `user.message` is one remedy, and reading the run's `result` directly is the other. The signal that the run is over is still sent, as `workflow_run.status_ended`.